**Credentials supported by `sshHostAllowlist` sessions**

`sshHostAllowlist` (beta) arrived for third-party (3P) deployments in Claude Desktop v1.40609.0 (2026-08-27) as the key admins used to turn on SSH remote sessions in the Code tab. Those sessions worked with a gateway, a Claude API key or Foundry. Bedrock and Vertex worked too, provided they used token-based credentials. File-based credential kinds were refused at session start, and the message named the kind.